**Reading token counts for each attempt**

In one example of server-side fallback (beta, Claude Messages API), `claude-opus-5-5` declined with 535 input tokens, and a fallback model answered with 412 input and 264 output tokens. The top-level `usage.input_tokens` and `usage.output_tokens` showed 412 and 264, leaving out the declined attempt. Its numbers appear in a per-attempt entry, typed `message` for the requested model, while a fallback model's entry is typed `fallback_message`. The array holding these entries is `usage.iterations`, and the declined attempt's entry reads:

```json
{
  "type": "message",
  "model": "claude-opus-5-5",
  "input_tokens": 535,
  "output_tokens": 0,
  "cache_read_input_tokens": 0,
  "cache_creation_input_tokens": 0
}
```